A front-end lead at a news publisher has a site that passes checks at the usual tablet and desktop widths, yet headlines still spill out of their boxes at sizes in between. She wants to improve what exists.

Anthropic's article "Build responsive web layouts" advises starting with an audit of breakpoints, the viewport widths where styles change, so that they align with content needs rather than generic device widths. Many layouts use the standard 768px and 1024px breakpoints but actually need adjustments at different widths, where specific content wraps or overflows.

For existing codebases with multiple stylesheets, the article says Claude Code, a command-line tool, can systematically audit responsive patterns. The suggested prompt is "find rigid layouts and suggest flexible alternatives". Claude Code then examines grid configurations, fixed-width containers and inflexible flexbox patterns across the project.